**Only when @-mentioned and private suggestions**

Selecting **Only when @-mentioned** under a Slack channel's **How Claude participates** setting also turns off Claude Tag's private suggestions in that channel. Private suggestions are cards in a thread, visible to a single person, that state what Claude offers to do. With this option chosen, Claude sends none of them to anyone in the channel. The setting belongs to that channel alone, since each channel has its own copy.